Claude's ICD-10 connector can show Clinical Documentation Improvement (CDI) specialists and auditors which diagnosis codes separate one severity level of a complication from another. The example prompt for this is "Search for diabetes codes with retinopathy complications - which codes distinguish between severity levels?" Diagnosis searches by disease name or medical terminology are what the connector's `search_codes` tool provides; by default, its description searches return only HIPAA-valid codes and leave out category headers that cannot be billed. The data is the 2026 ICD-10-CM code set.